A knitting-pattern explainer refuses to boot. Its developer, moving to the `anthropic` Python SDK 1.x, added the one-line switch that redirects the old HTTP library to the new one, but tucked it inside a `setup()` function below the usual imports.

The switch is `httpx2.alias_httpx()`, which makes `httpx` and `httpcore` resolve to `httpx2` and `httpcore2` for the whole process. It raises `RuntimeError` when either old package has already been imported, including by some other module loaded earlier. The fix is to move it to the very first lines of the application's entry point.

```python
import httpx2

httpx2.alias_httpx()

# every other import comes after this line
```

A repeated call is not the culprit: calling `httpx2.alias_httpx()` a second time is a no-op. The call is meant for applications only and never belongs on a library's import path.